`synthetic_marker` is the `provenance` type of a transcript message that the Compliance API's local session messages endpoint (GET `/v1/compliance/apps/sessions/local/{local_session_id}/messages`) generated itself. Neither party sent it during the session. Its text names the cause: the prompt history diverged from what was captured, the request's `system` field was present but is not shown, or re-sent history turns were withheld. Markers that report a mismatch with captured history can result from normal request or client processing, not only client modification.